Jonas develops a game-build agent whose asset tools are declared in a project config file. Sessions used to start quickly. Then he added a remote issue tracker directly in code, and now the first turn also holds for the slow asset server.

This follows from how the Claude Agent SDK times Model Context Protocol (MCP) servers, which connect agents to external tools. When `options.mcpServers` contains a stdio, HTTP, or SSE server, the first turn by default waits up to `MCP_TIMEOUT` (30 seconds by default) for a server that comes from a plugin or a settings file such as `.mcp.json`. An HTTP or SSE server with a cached tool list causes no wait, and a server providing the `permissionPromptToolName` tool falls under a separate rule.

To shorten the wait, Jonas can set `CLAUDE_CODE_MCP_STARTUP_WAIT_MS`, in milliseconds, in the `env` option. It requires Claude Code v2.1.274 or later.